Alistair Stephenson, Chief Strategy and Impact Officer of the National Domestic Workers Alliance, said domestic work and care work are not usually the first jobs people think about when discussing AI disruption, but they should be. His reasoning was that care is one of the fastest-growing and most essential sectors of the economy, and that it depends on "the human relationships, trust, judgment, and dignity that AI cannot replace."